**Q: What makes the Anthropic Go SDK's tool runner stop? I thought anything other than `tool_use` ended the loop.**

Two other values also keep it going. `BetaToolRunner`, the beta helper that runs the loop between Claude and your tools, decides by the message's `StopReason`:

- With `tool_use`, it executes the requested tools in parallel, adds the results and continues.
- With `pause_turn` or `compaction`, it sends the turn back unchanged so that the server can resume it.
- With any other reason, for example `end_turn` or `max_tokens`, it ends the loop and returns that final message without running tools.

A message cut short by `max_tokens` is therefore handed back to you as the final message, and no tools are run for it.